**Adding a new tool without losing cached context**

Editing `tools` in a Claude Messages API request invalidates the prompt cache for the whole conversation, since `tools` comes first in the cached prefix. To give the model a brand-new tool and keep the cache hit, leave that array and the prior messages untouched, and put the tool's full definition in a new system message at the end. Only that message gets processed as fresh input. The mechanism is defining a tool by value in a `tool_addition` block, in beta under `inline-tools-2026-09-15` on models with mid-conversation system messages. The cache benefit has a single exception, a `tools` array lacking any non-deferred tool (one without `defer_loading: true`).